A draft is returned only if it clears a quality bar in one writing agent that Anthropic described on May 19, 2026. The rubric used for scoring covers two things retrieved from memory: the user's voice and the editorial principles of Every. Scoring is done with outcomes, the rubric-based grading feature of Claude Managed Agents, and the product that applies it this way is Spiral by Every.